Developers commonly find it hard to link a Zoom Phone recording, the call's path or history, and webhook events to the same interaction. No single identifier should be relied on across every endpoint. Instead, store each call identifier emitted at every lifecycle phase and join them in a correlation table whose key is an internal interaction ID. The partner-built Zoom plugin for Claude gives this pattern under "Correlating Calls Across APIs and Events" in its reference "Forum-Derived Top Questions (Phone)".